**Q: We want to revive a shelved side project built on Claude Opus 3. Can we keep the model, and would moving off it cost more?**

Ordinary requests to it no longer work. Anthropic retired Claude Opus 3 (`claude-3-opus-20240229`) on January 5, 2026, and all requests to that model ID have returned an error since then. The exception was for researchers, who could request ongoing API access through the External Researcher Access Program.

The recommended move was a cheaper one. At retirement, Anthropic advised upgrading to Claude Opus 4.5, which it described as offering significantly improved intelligence at a third of the cost of Opus 3.